**An admin who made our parent-level API keys is leaving. Do the keys die when we remove her?**

*Also, I can't find a key that one of our Claude organizations created for itself.*

Her keys keep working. In centralized management (beta, Enterprise plans), parent-level keys belong to the parent organization, which represents your company, and they stay active after their creator is removed from it. The API keys page at admin.claude.com shows each parent-level key with its scopes, organization, creator, and creation date, so you can use it to find the ones she made.

The missing key is most likely scoped to a single child organization. Keys of that kind don't appear in the parent console. They stay in that child organization's own admin settings.